Amara operates her company's self-hosted runners for Claude Code. Engineers often re-open an old session just to reread it, without asking Claude for anything. She wants those sessions let go promptly, and she wants a number on her dashboard showing how many there are.

Claude Code 2.1.337 (December 4, 2026) covered both needs in the self-hosted runner. It changed the handling of a session that is re-opened with nothing to run: the session is released at the time set by `--release-idle-session-min`, if that is sooner than the release would otherwise come. The flag can thus bring the release forward for these sessions.

A metric named `ready_idle_sessions` counts such sessions. Amara reviews the value her runners pass to `--release-idle-session-min` and adds `ready_idle_sessions` to the figures she watches.